Over several years, volunteers at a food bank have shared donation links in newsletters, posts and partner emails, each labeling the links differently. The communications coordinator now struggles to read which campaigns bring visitors.

She needs a consistent UTM scheme, meaning one convention for the campaign tags on her URLs. The `ga4-campaign-tagging-audit` skill in the Google Analytics Skills – Automations.app plugin, listed in the Claude marketplace, does two things toward that. It audits the existing URLs, and it drafts a consistent UTM scheme for acquisition reporting in Google Analytics 4 (GA4).

Its purpose is attribution hygiene. It is not meant for automatically changing active links, so what she gets is an audit and a draft scheme. Updating links that are already live is outside the skill's intended use.